**Q: New to this. If an MCP server can notify me about things, how does my client find out which things it can watch and what I'd get back?**

With the Model Context Protocol's Events extension, as defined in SEP-3415 (created 2026-10-05, for protocol revision `2026-07-28` and later), the method you want is `events/list`. The server uses it to list its event types, meaning the kinds of occurrences a client can subscribe to. Every event type comes with four things: a name, an `inputSchema` describing the arguments you supply when subscribing, a `payloadSchema` for the event's payload, and the delivery modes that this type supports. So `inputSchema` tells you what to send, and `payloadSchema` tells you what to expect.